**Q: We replaced our agent identity signing key last month and now need to roll back an upgrade of our self-hosted Claude Managed Agents server. Can the rollback affect the key?**

It can. A rollback starts the old release from its old values files or its old Compose directory. Those may still hold or name the earlier key that the server used to sign agent tokens. Check them before rolling back, and if they do, first replace the earlier key with the key currently in use and its files.

In that case, also make `published_key_files` match the settings now in use. The old list can put a leaked key back into the key set you publish. This check applies whether the key changed on schedule or because of a leak.